`web_fetch_20260318` is the latest of four versions of the web fetch tool, which retrieves webpages and PDFs for Claude on Claude Platform. It supports dynamic filtering, in which Claude runs code to trim fetched content before it enters context, and it adds response inclusion control for agentic workflows. The other three remain available:

* `web_fetch_20260309`: dynamic filtering and cache bypass
* `web_fetch_20260209`: dynamic filtering only
* `web_fetch_20250910`: basic fetch

Dynamic filtering requires a Claude 4.6 or later model or Claude Mythos Preview.